**Is a Claude resumption token like a bearer ticket, where anyone holding the string can continue the turn?**

No, holding the string isn't enough. In Resumable Messages (beta, header `resumption-2026-10-08`), the token that lets you continue a stopped turn is scoped to whoever received it. Normally that means both the organization and the workspace, so a request from any other organization or workspace can't use it. On Amazon Bedrock, for `bedrock-mantle` and `bedrock-runtime` alike, the AWS account stands in for the organization and the workspace. One kind of token has an extra restriction: an `available_on_other_model` token is also bound to the platform, so it must be used on the platform that issued it.